Enterprise Frontier Safeguards ZDR is a zero data retention (ZDR) arrangement under which an organization can use Claude Opus 5.6, a model that otherwise requires 30-day data retention. Every other ZDR arrangement is called Legacy ZDR and is treated differently. Not all Legacy ZDR organizations can use the model under it, and some need approval or must accept terms first, so eligibility should be confirmed before traffic moves. For organizations on standard data retention, nothing changes.